**Does programmatic tool calling on the Claude API retain data?**

*It goes through `/v1/messages`, so I've been treating programmatic tool calling as ZDR eligible like any standard call. Am I wrong?*

Yes, eligibility depends on the feature and not only on the endpoint. Programmatic tool calling (`/v1/messages` with the `code_execution` tool) is not eligible for zero data retention, whether Legacy ZDR or Enterprise Frontier Safeguards ZDR, and it is not eligible for HIPAA readiness. It is built on code execution containers, and data is retained for up to 30 days.

The API shouldn't be relied on to reject such requests. Under ZDR, the data this feature handles falls outside your arrangement and follows the feature's own retention policy.